An online-course platform built two vetted helper agents, one that writes quiz questions and one that formats lesson pages. The developer wants the lead agent to use those two and invent no others. His first attempt was `subagents: {"type": "disabled"}`, and afterward the lead agent could not delegate to the quiz writer or the formatter either.

That setting is too broad. In Claude Managed Agents (beta), on the `multiagent_20261001` type, `subagents: {"type": "disabled"}` turns off the roster (the coordinator's declared subagents) as well. The narrower switch is `inline_agents`, which governs whether the coordinator may delegate to agents it defines itself, and which is enabled by default.

He should leave `subagents` enabled and set `subagents.inline_agents` to `{"type": "disabled"}`. The roster keeps working. If dynamic workflows are on for this agent, he also disables `inline_agents` under `workflows` and lists the workers in `workflows.predefined_agents`.